The product manager of a tutoring app sketches a switch for the lesson screen. Tutors would tap it to turn automatic meeting summaries on or off during a Zoom session embedded in the app. She asks her Android developer how long it will take.

He tells her the switch can't be built on the Zoom Meeting SDK. The Zoom plugin's meeting-sdk reference on AI Companion, in anthropics/knowledge-work-plugins, describes SDK access as read-only: an app cannot enable or disable AI Companion features via the SDK. AI Companion is the set of in-meeting features that includes Query, Smart Summary and Smart Recording, and account and meeting settings decide which ones apply.

What the app can do is read the state through `InMeetingAICompanionController`, here held in `aiController`:

```java
boolean isEnabled = aiController.isAICompanionEnabled();
boolean hasSummary = aiController.isFeatureAvailable(AICompanionFeature.SMART_SUMMARY);
```

They replace the switch with a status label.